"Picking the Right Model", a workshop from Anthropic's Code with Claude conference, lists two requirements for everyone: Claude Code and an `ANTHROPIC_API_KEY`. People who take Option B, which uses Sierra's tau2-bench as a stand-in when they have no eval of their own, additionally need `git` and Python 3.12 or 3.13.